**`ClaudeSDKClient` for a multi-turn session**

`ClaudeSDKClient` in the Python Claude Agent SDK holds a session across several turns. The Claude Cookbook vulnerability detection agent (April 22, 2026) opens it as an async context manager, then sends two prompts on the same client and consumes `receive_response()` after each:

```python
async with ClaudeSDKClient(options=tm_options) as tm_agent:
    await tm_agent.query(BOOTSTRAP_PROMPT)
    draft_tm = await collect(tm_agent.receive_response())
    await tm_agent.query(INTERVIEW_PROMPT)
    await collect(tm_agent.receive_response())
```

Here `tm_options` is a `ClaudeAgentOptions` object, and `collect()` is the recipe's own helper that iterates over the message stream and returns the final text.